**Q: My understanding is that Pacific Community Ventures removes workers' names before owners see the survey answers. Correct?**

Yes. Pacific Community Ventures (PCV), a community lender that surveys small business workers with its voice tool AIKKA, passes responses back to business owners with names stripped out. Anthropic's case study on PCV explains why the anonymity matters: workers tell an anonymous survey things they would never say to their boss. The owner therefore hears what workers said about matters such as retention and satisfaction without names attached to the answers. These surveys run as part of PCV's national Good Jobs Community of Practice program among small business owners and their workers.